# Worked example: showing that chat history survives a manifest clear

A developer has changed `clear-addin-cache.sh` in claude-for-msft-365-install, a plugin in Anthropic's `anthropics/financial-services` repository. The plugin's `verify` skill treats one statement as the load-bearing claim: clearing a manifest never touches the user's chat history. The developer has to prove that it still holds.

On macOS each Office app keeps manifests under `Data/Documents/wef` and storage under `Data/Library/WebKit/WebsiteData`, two different subtrees of its container. The proof records both trees before and after the operation, and it runs against the real `$HOME`.

```bash
snap() {
  for app in Excel Word Powerpoint; do
    find "$HOME/Library/Containers/com.microsoft.$app/Data/Library/WebKit/WebsiteData" \
         -type f -exec stat -f '%N %z %m' {} \; 2>/dev/null
    find "$HOME/Library/Containers/com.microsoft.$app/Data/Documents/wef" \
         -type f -exec stat -f 'WEF %N %z' {} \; 2>/dev/null
  done | sort
}
snap > before.txt;  <run the script>;  snap > after.txt;  diff before.txt after.txt
```

The mode chosen for the middle step matters. The script only lists when called with no arguments and only does a dry run with `--id <GUID>`, so the destructive operation requires `--id <GUID> --apply`. A passing diff shows the removed manifest and nothing else. Afterwards the developer restores any planted files and diffs again, confirming that the machine is as it was found.

Suppose the developer also inspects an exported IndexedDB file. Both `PRAGMA integrity_check` and `SELECT count(*)` fail on it with `no such collation sequence: IDBKEY`. According to the skill, the cause is WebKit's custom collation and not corruption, and the same failure occurs on the original file. Completeness is checked by running this query on both sides:

```sql
SELECT sum(length(value)) FROM Records;
```